**Q: What's `fallback_has_prefill_claim` for? It showed up in `stop_details` next to the token.**

That flag tells you whether a fallback credit retry can continue the partial response. Fallback credit is the beta Messages API feature (`fallback-credit-2026-07-01`) for cheaper retries of refused requests on another Claude model.

When the flag is `true`, append the refused `content` to `messages` as a single assistant message at the end, and send the token in `fallback_credit_token`. A fallback model such as `claude-opus-4-8` then continues from that point, and server tools that already ran aren't run again. Before appending, leave out tool calls that have no result and trim trailing whitespace. If server tools have run and the flag is `true`, the token works only when you continue the response.